**Q: Cleanup can't delete a scratch directory. Does the whole Claude Security fix run fail?**

It doesn't. In the Claude Security plugin for Claude Code, a path that cannot be removed during cleanup produces a printed warning, never a failed run.

The cleanup is done by `patch_artifacts.py` once the patch products are written. It removes the patch working ground: the `scratch-F<n>` workspaces, the `patch-<ts>` directory, and the `.claude-security-run/` directory above it when nothing else remains there. Each of those removals is fenced to that exact layout.